AI Fluency for Scientists (beta) is a Claude Academy course aimed at working scientists in the life sciences. Its audience covers bench, computational and clinical scientists alike. No AI experience is needed, so a researcher who has never worked with an AI tool is within the group that the course is designed for.